Two scripts at a crossword publisher start work with the same clue-checking agent. The first is a quick prototype. The second produces the weekly batch, and its author wants the code to state exactly which revision of the agent does the checking.

The Ruby SDK for Claude Managed Agents covers both cases. A session is a run of an agent that already exists, and `client.beta.sessions.create` accepts `agent:` in either of two forms: a plain ID, or a typed hash that names the version.

```ruby
# Plain ID
session = client.beta.sessions.create(
  agent: agent.id,
  environment_id: environment.id,
  async_tools: {type: "enabled"}
)

# Typed hash naming the version
session = client.beta.sessions.create(
  agent: {type: "agent", id: agent.id, version: agent.version},
  environment_id: environment.id,
  async_tools: {type: "enabled"}
)
```

Each call also passes `environment_id:`. Further options include `resources:`, for items such as mounted files, and `vault_ids:`, for stored credentials. Both scripts reuse the stored agent ID and do not call `client.beta.agents.create` on every request.